**`/plan didn't start` in a Claude Code cloud session**

In a cloud session, Claude Code can answer the `/plan` command with `/plan didn't start. Type it yourself in a session that only your account can send to`. The message asks for two things: that you type the command personally, and that the session accepts messages from your account alone. To resolve it, start a new session at https://claude.ai/code and type `/plan` there.